An astronomy club's observing-log agent is configured by a script that fills every unused option with an empty value. After a routine edit to the agent's instructions, the maintainer finds that the large multi-agent jobs he had switched off are available to the agent again.

His script sent `workflows: null`. On the `multiagent_20261001` type in Claude Managed Agents (beta), that value never means "off". Dynamic workflows, which let an agent start a run for work with many pieces, are enabled when `null` is sent while creating the agent or switching it to this type. An update that sends `null` enables them too.

Turning them off takes an explicit value:

```json
"workflows": {"type": "disabled"}
```

Once that is set, later updates that leave `workflows` out keep it off. The script should therefore either drop the field from updates or send the disabled value.